**Feed names for Claude Tag settings: a mapping table**

`updated_fields` on a `ccr_agent_updated` Activity Feed event reports which Claude Tag settings changed on a Slack channel or workspace, and most entries use the feed's vocabulary rather than the setting's name.

| Setting | Feed name |
| --- | --- |
| `enabled` | `slackbot_version` |
| `instructions` | `system_prompt_addendum` |
| `model` | `default_model` |
| `environment_id` | `default_environment_id` |
| `guest_policy` | `guest_policy` |
| `reply_mode` | `self_sleep` and `wake_level` |

Every `reply_mode` change produces both of its names. The Claude Tag API is in beta for Claude Enterprise organizations only, and changes are recorded while the Compliance API is on.